**Where in my driver can I look at requests that don't come from `navigate`? I'm new to browser automation.**

Look for the request hook, a function your automation library calls before each request. If the driver you wrote for the browser toolset (Anthropic Python and TypeScript SDKs, beta) supports request interception, that hook can check traffic the URL policy never receives, such as link clicks, form submissions and page resources. Have the hook call the same checking function that your URL policy calls, so the rules exist in one place.

Three kinds of traffic slip past a hook like Playwright's `context.route("**/*", ...)`: WebSocket handshakes, service-worker requests and redirect hops. Block service workers, and check WebSocket handshakes and redirect hops with a hook that does see them.